The anthropics/healthcare clinical trial protocol template, an asset of Anthropic's clinical-trial-protocol skill, separates adverse events into unsolicited and solicited ones. An unsolicited event occurs without any prompting or in response to a general question, such as whether the participant has noticed anything different since starting the study or beginning the study intervention. A solicited event is one that is specifically asked about, and the template's example is "Have you noticed any dry mouth since you started the study medication?"